**Stopping a runaway build from eating all the RAM in Claude Code**

*Q: On my WSL machine, a build Claude kicked off swallowed all the memory. Can I put a ceiling on that?*

On Linux and WSL, with Claude Code v2.1.233 or later, set `CLAUDE_CODE_TOOL_MEMORY_LIMIT` to a size:

```bash
export CLAUDE_CODE_TOOL_MEMORY_LIMIT=4G
claude
```

This caps memory for Bash, PowerShell, and Monitor tool commands, so a single runaway build can't take what the rest of the session needs. The cap is shared: all of the session's commands count together against that `4G`, not each one separately. If they can't stay under it, the kernel kills a command.

Check your version if you use the Monitor tool, because before v2.1.246 its commands ran outside the cap.